A developer who has meeting details and events working may next need live audio/video during a meeting, which the Zoom plugin treats under Real-Time Media Streams. Downloading recordings once the meeting is over falls under Recording & Transcription. Creating and managing meetings from code is the subject of Meeting Automation. These three are the related use cases named by "Meeting Details with Event Subscription", the partner-built guide in the anthropics/knowledge-work-plugins repository.